**Q: Telehealth app on iOS with Zoom's Meeting SDK. What does the Zoom plugin suggest for the client side?**

Three design points make up the telehealth client app scenario in the iOS Meeting SDK guidance of the partner-built Zoom plugin for Claude, found in Anthropic's knowledge-work-plugins repository. First, the user joins the meeting as an attendee, and the app uses strict permission prompts. Second, the app relies on waiting-room and status callbacks to provide a guided UX, meaning the interface walks the user along based on what those callbacks report. Third, it records app-level diagnostic events for support triage, so that support staff have events from the app itself to work from when sorting out a problem.